`get_parser`, imported from `allotropy.parser_factory`, is the function that the instrument-data-to-allotrope skill in Anthropic's Bio-Research plugin uses in its reference to check support in the allotropy Python library. The call takes a member of the `Vendor` enum (from the same module) and sits in a try/except block. If it returns, the code reports support, and if it raises an exception, the vendor is treated as not supported.

```python
from allotropy.parser_factory import get_parser

# Check if a vendor/file combo is supported
try:
    parser = get_parser(Vendor.BECKMAN_VI_CELL_BLU)
    print("Supported!")
except Exception as e:
    print(f"Not supported: {e}")
```